# Two engineers at a whiteboard: why the deploy gets a thread

**Noor:** We're on Claude Managed Agents, the beta with the `managed-agents-2026-04-01` header. What do async tools give our release agent?

**Pavel:** Use of the waiting time. `deploy` is a custom tool, so our code runs it, and it's slow. With async tools we can ask for the release note as soon as the deploy starts, and the agent can draft it during the deploy.

**Noor:** Does that need a second session?

**Pavel:** No, one session covers both. The client has three jobs: start the tool when its call's event shows up, message the agent in the meantime, and deliver the result once there is one. In Python, the first two fit in one branch of the loop over the event stream:

```python
case "agent.custom_tool_use" if event.name == "deploy":
    threading.Thread(target=deploy, args=(event.id, event.input)).start()
    send_message("While that runs, draft the release note.")
```

**Noor:** And `deploy` and `send_message` are ours?

**Pavel:** Yes. `send_message` posts a `user.message`. `deploy` does the work and then sends a `user.custom_tool_result`. It gets `event.input` for the arguments and `event.id` to identify the call.

**Noor:** Why not call `deploy` directly?

**Pavel:** The loop would be stuck inside it. On a thread, the loop stays free to send the follow-up and read whatever the agent writes.

**Noor:** One worry. That branch fires with no approval check.

**Pavel:** Correct, it never looks at the call's permission outcome. That limits it to tools on `always_allow`, which is the default for a custom tool created through the API. If we change the permission on `deploy`, this branch is no longer suitable as written.